**Q: New admin here. We don't use group mappings in Claude Enterprise. Can I change lots of people to the custom role at once, or is it one by one?**

You can change many at once with the bulk assignment tool, the migration path for organizations that haven't enabled group mappings:

1. Go to Organization settings > Members.
2. Use the Role and Group filters to select the members to migrate.
3. Click "Update # selected."
4. Under Action, select "Change role."
5. Under Role, select "Custom."
6. Click "Update members."

Finish creating roles and groups first, and confirm each selected member is in a group assigned to a custom role, or they lose access to all governed features. Switching Owners or Admins removes that access. Start with a pilot team, and don't enable group mappings during this setup.